A travel-planning startup has narrowed its shortlist to Claude Opus 5.6 and Claude Sonnet 5.6. The developer fears that the cheaper model means a smaller context window or older knowledge.

These headline specifications are identical. Each model has a 1M-token context window, 128K maximum output on the synchronous Messages API and a reliable knowledge cutoff of October 2026. Each uses adaptive thinking, always on, in which the model decides how much to think. The effort parameter that steers it defaults to `medium` on the Claude API for both.

Base prices differ by a factor of two:

| Model | Input per million tokens | Output per million tokens |
| :--- | :--- | :--- |
| Claude Opus 5.6 | $4 | $20 |
| Claude Sonnet 5.6 | $2 | $10 |

Choosing Claude Sonnet 5.6 halves the per-token price and keeps the same context size, output limit and cutoff.